**Design note: a chart-reading assistant for financial presentations, built on the Claude API**

*Goal.* Analysts submit presentations and report pages, then ask questions about the charts in them. The design follows the Claude Cookbook recipe "Working with charts, graphs, and slide decks" (March 3, 2024), which uses `claude-sonnet-5-5` in its code.

*Input format.* Everything enters as a PDF. For a standalone chart or graph, the recipe's preferred method draws on Claude's vision capabilities and its PDF support feature, pairing a PDF of the chart with a text question. A typical slide deck gets the same treatment: the analyst downloads it as a PDF, and the application passes that file straight to Claude.

*Rationale.* When Claude handles a PDF document, it works from the extracted text and from vision together. That combination suits slides, which are dense with charts and serve as a critical information source in financial services.

*Prompt variants.* The interface offers two optional preambles, each addressing a difficulty that the recipe identifies.

1. **Complex chart.** The application puts the recipe's instruction, "First describe every data point you see in the document", ahead of the analyst's question. Its effect is comparable to traditional chain-of-thought prompting, in which the model reasons through steps before answering. This variant is meant for very complicated charts and graphs.
2. **Color-heavy chart.** The application asks Claude to first identify the colors in the graph with HEX codes (hexadecimal color values). The recipe reports that Claude occasionally struggles where many colors encode the information, as in a grouped bar chart containing many groups, and that naming the colors this way can raise accuracy.

*Default path.* Simple charts use neither preamble, and the request contains only the PDF and the question.